**New instructions have to wait until the cap is changed**

Once spend on a Claude Managed Agents (beta) session has reached or passed its budget, asking the agent to begin something new fails with a 400 error. The response is useful for debugging, because it lists the events that are still allowed, namely those that settle in-progress work. Changing or removing the budget resumes the work the budget paused. The typical event rejected at the cap is `user.message`.